Proposals and contracts is a key feature of the Bonsai plugin for Claude. Claude drafts proposals, contracts and quotes based on the user's templates, with pricing and taxes included. The user then reviews the draft and sends it from Bonsai. Bonsai's marketplace listing describes the outcome as "A client-ready document in minutes" and suggests trying "Draft a web design proposal for Acme."